Deploying and scaling pods, managing packages through Helm charts, and checking pod logs and status while debugging a cluster are the example tasks behind one recommendation in the claude-automation-recommender skill. The skill, part of the claude-code-setup plugin, treats K8s manifests, Helm charts and cluster debugging as its triggers. The MCP (Model Context Protocol) server it names for them is Kubernetes MCP, described as best for managing a Kubernetes cluster.